Priyanka maintains a handful of small Python helpers and would like a Claude-backed agent to call them. She started hand-writing a description of each function and its arguments, then wondered whether the function itself could simply be handed over.

With LlamaIndex it can. The Claude Cookbook's ReAct agent tutorial from March 2024 takes an ordinary function that has type hints and a docstring and wraps it with `FunctionTool.from_defaults`, imported from `llama_index.core.tools`:

```python
from llama_index.core.tools import FunctionTool

def add(a: int, b: int) -> int:
    """Add two integers and returns the result integer"""
    return a + b

add_tool = FunctionTool.from_defaults(fn=add)
```

The function goes in through the `fn` argument. The tutorial treats `multiply` the same way to get `multiply_tool`. Priyanka can wrap each helper like this and pass the resulting tools, as a list, to a ReAct agent.